**Questions and answers: what travels with a Claude for Manufacturing payload**

The Claude for Manufacturing plugin in anthropics/claude-plugins-official defines handoff contracts, which are the agreed data shapes passed from a producing skill to a consuming skill. Several pieces of information accompany the values themselves.

**What is provenance, and which fields need it?**
Provenance is a note of origin, such as the file, page, record or prior job behind a value. Every derived field needs it. A field counts as derived when the producing skill worked it out rather than read it.

**Why is provenance set at the contract level?**
Trade study scores, recurrence findings, cited work orders, quote cost lines and extracted RFQ fields each require it independently. The contracts README concludes that this makes it a contract rule, not a set of separate skill rules.

**How does a consumer know that a determination was approved?**
The payload says so. When a chain has a gate ahead of a handoff, the contract records the approver and the time of approval. A consumer must never have to infer from context whether it holds an approved determination or a draft.

**Is approval state more important for some contracts than others?**
According to the README, it matters most for the supplier-caused flag, which `root-cause-capa` emits and `supplier-quote-request` consumes. That determination is commercially significant.

**How are changes to a contract tracked?**
Each contract has an integer named `contract_version`. A change of shape increments it, and a change of values does not. A consumer reading an older version takes the fields it knows and handles the rest as absent, applying the missing behavior declared for each field.